**A Monday check for new roster exports**

HR at a publishing house drops fresh Workday exports into the close folder at unpredictable times. A senior accountant peeks in every Monday morning and reruns her comparison if something new has arrived.

She has already saved the workflow in Claude Cowork as a skill named `/headcount-recon`, so she can hand the weekly check to a scheduled task with this prompt:

```
Set up a scheduled task for every Monday at 9am: if a new Workday export is in FY26-Close/Headcount, run /headcount-recon on that export, the FY26 plan, and the payroll register, and write the by-cost-center recon there.
```

The task ties the roster, plan, and payroll by cost center and writes the categorized list of differences to the folder. Because that folder is on her computer, the machine must be on and awake with the Claude desktop app open.